**What the "Apply a change" procedure covers for Claude Enterprise MCP tunnels**

"Apply a change" names the procedure that deploys edited values or config files to an MCP tunnel stack that is already running in Claude Enterprise. Its aim is to interrupt as few calls as possible while the edit rolls out. Four deployment methods have their own steps: Helm, Argo CD, `kubectl apply` (which includes Kustomize) and Docker Compose. The Kubernetes methods work from edited chart values, while Docker Compose works from the files in `config/`.